**Checkpoints of the Access Transparency transparency log are never cached**

A checkpoint is the signed statement of tree size and root hash that `GET /v1/compliance/transparency_log/checkpoint` returns for the Compliance API's Access Transparency transparency log (beta). It must never be cached. A stale checkpoint hides the log's current size, so Access Transparency events that were served recently look uncovered. The caching rule is separate from durably saving the last verified checkpoint, which a verifier keeps in order to demand proof that the log still contains everything that checkpoint covered.